Which model should a warehouse-inventory agent use if it lives on Microsoft Foundry (hosted on Azure) and has to ration its own effort across a long stock audit? The engineer's first draft names Claude Opus 4.7, the model that the agent has used so far.

Rationing work across a loop is the job of task budgets: an advisory token total placed in `output_config.task_budget`, available in beta on the Messages API with the header `task-budgets-2026-03-13`. On Foundry hosted on Azure, just six models support them: Claude Opus 5.5, Claude Opus 5, Claude Opus 4.8, Claude Sonnet 5.6, Claude Sonnet 5.5 and Claude Haiku 5.5. Claude Opus 4.7 is absent from that list, as are Claude Opus 5.6 and every Fable and Mythos model. To get task budgets there, the engineer moves to one of the six, such as Claude Opus 4.8.